Luis owns a commercial painting company and has finished his first bid for a school district job. He wants to know what to verify before it goes out.

The grant-rfp-writer skill in Anthropic's Small Business plugin sets a pre-submission check of seven points, run before anything is sent:

1. Every row of the compliance matrix is complete. The matrix maps each requirement to the part of the response that answers it.
2. Every page and format limit is respected.
3. Every form is present and signed.
4. No placeholder or gap marker, the note that flags missing information, remains anywhere.
5. Portal registration is active and the credentials are tested.
6. The deadline is confirmed.
7. File names and formats match what was specified.

Mechanics get this attention because, as the skill warns, a technically excellent response that misses a required form scores zero.